On a hotel chain's internal catalog page, the name column went blank and the "uploaded by us" filter stopped matching anything. The only recent change was removing a preview header from the calls that fetch Claude's instruction folders.

The page reads Agent Skills from the Claude Skills API, and responses without `skills-2025-10-02` use a different shape. Three edits fix the code:

- Rename `display_title` to `display_name`, the Skill's label.
- Rename `latest_version` to `latest_version_id`, the pointer to the newest version. It now holds a version ID such as `"skver_01AbCdEfGhIjKlMnOpQrStUv"` rather than an epoch-microsecond string.
- Read `source.type` instead of comparing `source` to a string.

The filter broke because `source` was the string `"custom"` or `"anthropic"` under the beta and is now an object:

```json
{"type": "custom"}
```